# Worked example: a version floor meets a mixed Windows fleet

This example concerns the standalone Claude Science desktop app, which has closed. Claude Science is now in Claude, and access to the app ended on December 16, 2026 (January 8, 2027 for Enterprise).

**Setup.** A lab has Windows PCs on version 0.1.60 and others on 0.1.61. Its security software allows apps by SHA-1 thumbprint, a value that identifies one signing certificate. Its deployed `config.toml` turns off the background check for updates:

```toml
[update]
auto_update = false
```

**Event.** Suppose Anthropic raises the minimum supported version above 0.1.60. On the older PCs, the app tells members to update Claude Science, and Claude gives no reply until they do. The lab's admin can't lower the floor, since admins don't configure it.

**Updating.** Because the background check is off, the admin tells members to update from inside Claude Science. Pushing a freshly downloaded installer isn't possible: the app is no longer offered for download, and the lab's endpoint tool can push only copies it already holds.

**The allow list.** While the fleet is mixed, it needs two entries:

* `0D7581D2C51C59DF686C3000C70BF543F9F6C6CB` for versions through 0.1.60
* `60C2D9C51F09822FFF4F194DE9EEDB67451292D1` from version 0.1.61, valid until October 28, 2027

The admin keeps both until every PC runs 0.1.61 or later.

**A side question.** A colleague asks whether 0.1.60 loses its valid signature once the older certificate expires. It doesn't. Windows still accepts those versions as validly signed, because each signature carries a trusted timestamp.